Felix pushed a fix to his team's Plugin repository. The API output shows his commit hash, so he told everyone the change had been taken in, yet a colleague doubts it.

The colleague has a point. In List Plugin Marketplaces (`GET /v1/organizations/plugin_marketplaces`), `last_sync_read_sha` is the commit read by the last synchronization attempt that reached the repository, whether or not its content was then accepted. Felix has to read `sync_status`, the outcome of the most recent synchronization, alongside it. An attempt ending `failed_auth` or `failed_transient` leaves `last_sync_read_sha` unchanged, so the hash may come from an earlier attempt.

The field is null until an attempt has first read the repository, and for a marketplace not synchronized from a repository. This Plugins API endpoint is for Claude Enterprise organizations only, and not for those with HIPAA readiness enabled.